A freelance developer named Tomás is building a server for the Model Context Protocol (MCP) and has bookmarked an old design proposal because its TypeScript snippets are short and easy to follow. He plans to copy the request types straight from it and treat them as the rules his server must meet.

That bookmark, SEP-1319 (created 2025-08-08), is the wrong place to take requirements from. The proposal has reached Final status, which means it is preserved as a historical record of the design as it was accepted. Anything that changed in the protocol after finalization does not appear in it. Tomás can still read SEP-1319 to understand why MCP request payloads were separated from RPC method definitions. For what his server has to implement, he should work from the current MCP specification and check its changelog, since those two are authoritative.